Sofia administers her nonprofit's Anthropic organization. She lists the service accounts in the default workspace and the result looks shorter than she expected. A service account she was counting on seeing there is absent, and she suspects her script dropped a row.

Her script may be fine. It calls the Claude API's beta List Service Account Workspace Members endpoint, `GET /v1/organizations/workspaces/{workspace_id}/service_accounts`, and the implicit default-workspace membership is not included in that endpoint's list. A service account missing from the results can therefore still have that implicit membership.

Two other checks are worth making before she draws conclusions. Memberships of archived service accounts are also omitted, and results come in pages of 20 by default, so a non-null `next_page` value means more entries remain. The call requires an OAuth access token with the `org:admin` scope.